Three conditions must hold before a running tool runner (the beta Claude SDK agentic loop helper) can gain or lose tools. The model supports mid-conversation system messages and tool changes, the runner was created with the `inline-tools-2026-09-15` beta, and the platform accepts that beta. The calls that make the change are named per language:

- Python: `add_tools()` and `remove_tools()`
- TypeScript and PHP: `addTools()` and `removeTools()`
- Java: `addTool()` and `removeTool()`
- C# and Go: `AddTools()` and `RemoveTools()`